A job board turns résumés into candidate profiles with structured outputs, where Claude replies in JSON that follows a schema. Its parser grabs the first piece of text in the response and copies values into spreadsheet columns by position. After the switch to Claude Opus 5.6, both shortcuts are unsafe.

A Claude Opus 5.6 response can contain an earlier `text` block with unfinished JSON. The parser should take the JSON output from the last `text` block, and only when the stop reason is `end_turn`.

Field order also can't be assumed. Optional fields can appear in any order, and so can every field in the input of a strict tool, meaning a tool marked `strict: true`. The fix is to look values up by key, as in this Python line for a parsed profile:

```python
row = [profile["name"], profile.get("phone"), profile.get("website")]
```